Dmitri maintains an agent that audits spreadsheets for a finance team. He has already summarized long conversations through `messages.create()` with the `compaction` param of the `compact-2026-09-04` beta. Now that the agent is moving to the Anthropic TypeScript SDK's beta tool runner, he plans to copy the same param into his `toolRunner()` call.

A tool runner does not allow that: `compaction` can't be set on it. The runner is a loop that sends a series of requests, and with that param in place every one of them would compact the conversation again.

The route for a tool runner is a method call at the moment Dmitri picks. He passes `betas: ['compact-2026-09-04']` to `anthropic.beta.messages.toolRunner()` and then schedules a compaction:

```ts
runner.compactBeforeNextTurn();
```

The runner then requests the summary and replaces its message history with the compaction response.